`dangerouslyAllowBrowser` is a setting in the Claude TypeScript SDK. Setting it to `true` makes the SDK send this header:

```
anthropic-dangerous-direct-browser-access: true
```

The Claude API requires that header on any request sent directly from a browser, which is a cross-origin (CORS) request. Using it exposes the key, since anyone who uses the page can read a credential in its code. The header also isn't always enough, because certain organization and workspace settings block browser requests regardless.